**I've been handed our migration from Anthropic managed to Google managed Claude on Google Cloud. What's the checklist?**

Moving from Claude Models on Google Cloud (Anthropic managed) to Claude Models on Google Cloud (Google managed) has five steps:

1. Confirm that your project and the calling identity meet the access requirements, including an IAM role with `aiplatform.endpoints.predict`.
2. Install the SDK package containing the Vertex client, such as `pip install -U "anthropic[vertex]"` for Python.
3. Change the import and client, which in Python means `AnthropicVertex` replaces `AnthropicGoogleCloud`.
4. Review your model IDs, and make sure your code uses no unsupported feature, such as the Files API.
5. Send a test request, then run your own code.

Read up on the Google managed offering's rate limits, which Google Cloud manages, before production traffic moves.